# Interview question with a model answer: scripts in a PDF form Agent Skill

**Question.** You are authoring an Agent Skill, a directory with a `SKILL.md` instruction file and bundled scripts, that helps Claude understand, validate and fill PDF forms. Which jobs go to scripts, which go to Claude, and how do your instructions express the split?

**Model answer.** I would sort the jobs by their nature.

*Validation is deterministic*, so I would write `validate_form.py` and bundle it. Asking Claude to generate validation code is the weaker choice for that kind of operation.

*Understanding the layout suits vision.* A PDF can be rendered as images, and Claude's vision capabilities help analyze layouts and structures. The instructions would begin with a conversion:

```bash
python scripts/pdf_to_images.py form.pdf
```

Claude then looks at each page image to identify the form fields and see their locations and types. I would have to write `pdf_to_images.py` myself.

*Filling is a utility script*, documented with a one-line purpose and its command:

````markdown
**fill_form.py**: Apply field values to PDF

```bash
python scripts/fill_form.py input.pdf fields.json output.pdf
```
````

*The verb states my intent.* "Run `analyze_form.py` to extract fields" tells Claude to execute the file. "See `analyze_form.py` for the extraction algorithm" tells it to read the file as reference. The file is the same in both sentences and the action differs, so I would pick the verb deliberately.

**What the interviewer listens for.** A strong candidate bundles a script for the deterministic work, uses page images for layout analysis, accepts responsibility for writing the conversion script, and distinguishes executing a script from reading it.